Reviewing a draft spreadsheet, a private equity associate finds two columns about cash generation with similar names and very different percentages. He suspects one of them is a mistake. The comps-analysis skill in Anthropic's financial-services repository, which teaches Claude to build comparable company analyses (peer comparisons of operating metrics and valuation multiples), defines these as two separate ratios:

```excel
FCF Margin = Free Cash Flow / Revenue
FCF Conversion = FCF / Operating Cash Flow
```

FCF stands for free cash flow, and it is the numerator in both formulas. The difference lies in the denominator. FCF Margin divides free cash flow by revenue, while FCF Conversion divides it by operating cash flow. Different percentages are therefore expected, and the associate can check each column by confirming which figure it divides by. The skill suggests adding FCF metrics when cash generation is the key story of the analysis.